Someone who wants Claude to analyze, summarize or explore the data in their Strava account can find an integration for that purpose in the Claude marketplace on claude.com. The entry is named Strava, its description reads "Analyze, summarize, and explore your Strava data", and the way to add it is a link labeled "Add to Claude".